**"Isolate the desktop": what the step requires**

Isolating the desktop is a safety step for the Claude SDK computer toolset (beta, Python and TypeScript), needed on anything other than a throwaway machine. It has these parts:

- Each session gets a dedicated container or VM with minimal privileges.
- That environment holds no credentials and has no host mounts.
- Only the applications that the task needs are installed.
- The code calling the Claude API runs outside it.

The SDK doesn't set any of this up. Isolation falls to your driver and your deployment.